**Q: Am I right that a meeting recorder and an embedded meeting app use different skills in the Zoom Plugin?**

Yes. The Zoom Plugin, which lives in partner-built/zoom-plugin of the anthropics/knowledge-work-plugins repository, has two build entry skills, and those projects fall on opposite sides of the split. `skills/build-zoom-meeting-app/SKILL.md` implements an embedded or managed meeting app. `skills/build-zoom-bot/SKILL.md` implements a meeting bot or recorder. A recorder therefore belongs with `build-zoom-bot`, and an embedded meeting experience belongs with `build-zoom-meeting-app`. In the README, the matching slash workflows are `/build-zoom-meeting-app` and `/build-zoom-bot`, and the latter is described as building "bots, recorders, and real-time meeting processors".